**Can I get rid of the two-minute timer on Claude Code's dangerous delete prompts? I was going to put a variable in my Claude Code settings file.**

The variable is `CLAUDE_CODE_DISABLE_DANGEROUS_RM_TIMEOUT`, set to `1`, but a Claude Code settings file is the wrong place for it. Put it in the environment that starts Claude Code, such as your shell or the Agent SDK's `env` option:

```bash
export CLAUDE_CODE_DISABLE_DANGEROUS_RM_TIMEOUT=1
claude
```

Its effect on critical-path removals (`rm` on targets Claude Code treats as critical) differs by mode. In `bypassPermissions`, the terminal prompt loses its time limit and the VS Code chat panel asks you. In `auto`, the classifier decides, in the terminal, the VS Code chat panel, `-p` runs and Agent SDK sessions.